A developer on a recipe-planning app tries two ways of keeping repeated context stored, runs each three times, and finds one 4% cheaper. She is ready to rewrite the service around it.

That gap is too small to act on. Prompt caching on the Claude API stores a repeated prompt prefix, and cost comparisons between its settings are noisy. Anthropic's triage measurement on Claude Sonnet 5.5 shows how noisy. It compared the 5-minute duration, the 1-hour duration, and keep-alive requests, which refresh the 5-minute cache during pauses. With no pauses, the keep-alive setup sends no extra requests and so matches the plain 5-minute setting. The two still differed by as much as 23% within a single run.

A few percent in a three-run average is therefore not a clear effect. Anthropic removed between-session noise by re-billing each session's own tokens at 1-hour cache prices, a check she can repeat.